The server setting `egress.allowed_hostnames` defines where the egress gateway of self-hosted Claude Managed Agents may connect. With that gateway (the `cma-egress` proxy) on, sandboxes have no other route to the internet, and the gateway reaches only the listed hosts. Each entry is an exact public hostname such as `api.github.com`, and wildcards are not allowed. Add every host that your agents' commands download from. If the sandbox image is one that you built yourself, start the worker through `cma-with-egress`.